**Q: A colleague told me Anthropic's Claude for Financial Services repo is MIT licensed. Is that the right license?**

Your colleague has the wrong one. The anthropics/financial-services repository, titled Claude for Financial Services, is licensed under the Apache License 2.0. The repository holds reference agents, skills and data connectors for investment banking, equity research, private equity and wealth management workflows.

Access to third-party data is a separate matter from that license. The repository's connectors are MCP servers from providers such as FactSet, Morningstar and PitchBook, and MCP access may require a subscription or API key from the provider.